Deleting a transcript is the developer's job in Claude Managed Agents (beta): sessions are stateful resources, and their transcripts persist up to the point of deletion. This applies to sessions in which several agents are coordinated through multiagent orchestration. In eligibility terms, multiagent orchestration is marked as not eligible for Zero Data Retention (ZDR), apart from self-hosted Managed Agents covered by Legacy ZDR.